**Getting a plugin's user config value into MCP headers**

A plugin author who wants a user config value in the headers of an MCP (Model Context Protocol) server has two options in Claude Code. The helper script that generates headers can read the value from a config file, or `${user_config.KEY}` can go in the `headers` field, where no shell parsing occurs. Placing the reference in the helper command itself gets the server reported as misconfigured, with nothing substituted, since a shell executes that command. Versions before v2.1.207 did substitute `${user_config.*}` values in a plugin's `headersHelper`.